**The Claude Code setup where ZDR is the only path to BAA coverage**

How Claude Code authenticates affects its status under Anthropic's Business Associate Agreement (BAA). For one method, zero data retention (ZDR) is the sole qualifying condition, and applying the HIPAA configuration for Claude Code (local mode) and Cowork (local mode) is not an alternative. Because only qualified accounts can get ZDR, an account without it has no BAA eligibility for this setup. The method in question is running Claude Code with a Claude Console API key.